# Lab handout: kilometers to miles with the Claude C# SDK

In this lab you run Claude Opus 5.6 with one tool, using the C# SDK's tool runner. The runner is in beta; it executes tools when Claude calls them and manages conversation state.

```csharp
using System.Text.Json;
using Anthropic;
using Anthropic.Helpers.Beta;
using Anthropic.Models.Beta.Messages;
using MessageCreateParams = Anthropic.Models.Beta.Messages.MessageCreateParams;
using InputSchema = Anthropic.Models.Beta.Messages.InputSchema;
using Model = Anthropic.Models.Messages.Model;

var client = new AnthropicClient();

var toMiles = new BetaRunnableTool
{
    Name = "km_to_miles",
    Definition = new BetaTool
    {
        Name = "km_to_miles",
        Description = "Convert kilometers to miles.",
        InputSchema = new InputSchema
        {
            Properties = new Dictionary<string, JsonElement>
            {
                ["km"] = JsonSerializer.SerializeToElement(
                    new { type = "number", description = "Distance in kilometers" }
                ),
            },
            Required = ["km"],
        },
    },
    Run = (toolUse, _) =>
    {
        var km = toolUse.Input["km"].GetDouble();
        return Task.FromResult<BetaToolResultBlockParamContent>($"{km * 0.621371}");
    },
};

var runner = client.Beta.Messages.ToolRunner(
    new MessageCreateParams
    {
        Model = Model.ClaudeOpus5_6,
        MaxTokens = 1024,
        Messages = [new BetaUserMessageParam { Content = "How many miles is a 42 km race?" }],
    },
    [toMiles]
);

await foreach (var message in runner)
{
    Console.WriteLine(message);
}
```

**Observation 1: the aliases point at two namespaces.** Compare the last three `using` lines. `MessageCreateParams` and `InputSchema` resolve to `Anthropic.Models.Beta.Messages`, while `Model` resolves to `Anthropic.Models.Messages.Model`, with no `Beta` in its path. The file also imports `Anthropic.Helpers.Beta` and `System.Text.Json`.

**Observation 2: you author the schema.** The `BetaTool` in `Definition` has a `Name`, a `Description` and an `InputSchema`. Every parameter is a `JsonElement` built from an anonymous object, and `Required` names the mandatory ones. The string `"km"` appears in `Properties`, in `Required` and in the lookup inside `Run`, so keep the three spellings identical.

**Observation 3: the request precedes the tools.** `client.Beta.Messages.ToolRunner` receives the `MessageCreateParams` first and the list of runnable tools second. The user's question is a `BetaUserMessageParam`, and `await foreach` delivers the messages.

**Your turn.** Write a `miles_to_km` tool in the same shape and add it to the list passed to the runner.